`allow_<host>_<port>` is the name of the draft rule that NVIDIA OpenShell files on its own for every connection it denies. The draft covers that host and port with any method and any path. In the openshell-policy quickstart (anthropics/claude-quickstarts), nobody asked for these drafts, so the reviewer rejects each without a proof, recorded as `gateway_draft`, and does not count it against the session.